An alerting rule at a ski-resort booking company looks for the text "does not belong to this organization". It never fires for the part of the system that uses Claude Models on Google Cloud (Google managed), although retries there clearly fail whenever a different identity sends them.

The wording differs on that platform. With fallback credit, the beta (`fallback-credit-2026-07-01`) that lets a refused request move to another Claude model without paying to cache the conversation twice, the wrong-organization error ends with `this account` on Claude Models on Google Cloud (Google managed) and on Amazon Bedrock:

```text
fallback_credit_token: does not belong to this account
```

This is a 400 `invalid_request_error`. On both platforms the refusal's credit token is bound to the caller identity, since they have no workspaces. Add the second string to the alert, and send each retry with the credentials that the refused request used.